**We're on Claude Platform on AWS. Do we get the full 72 hours I heard about?**

*A colleague told me there are three days to sort out a broken EFS bucket before anything is lost, so I planned to look at it after the weekend.*

Don't count on three days. The figure applies to Claude Platform: after a customer-owned Amazon S3 bucket fails under Enterprise Frontier Safeguards (beta), Anthropic deletes whatever Sealed Safety Data it hasn't recovered about 72 hours after that data was sent. The clock starts when the data was sent, so it may already be running by the time you notice.

On Claude Platform on AWS the time can be shorter. Tell your Anthropic account team as soon as you notice the failure, and restore the bucket without waiting for Monday.